**`settings_history_limit_exceeded`**

`settings_history_limit_exceeded` is an HTTP 400 error code from Update Claude Code Managed Settings Configuration, a beta Claude API endpoint for Claude Enterprise organizations. It signals that the organization has reached its settings history limit, a cap on stored versions of its settings documents. Nothing in the API or claude.ai lowers the count, so the step to take is contacting support. Creating or deleting group settings, creating or clearing the default settings, and reordering are refused. Changing the mode still works, unless it would copy the organization settings into a new default.